**Key fields extracted by `subpoena-triage`**

Step 2 of the `subpoena-triage` skill, in the litigation-legal plugin of Anthropic's claude-for-legal repository, tells Claude to extract nine key fields from a subpoena. They are the issuing authority (court, agency, or counsel if civil), the issuing party, the case caption, a numbered list of document categories sought, and testimony topics for a deposition (Rule 30(b)(6) designations). The remaining fields are the response or objection deadline, computed from the date served under the applicable rule, the production date, the geographic scope (custodians, locations, systems), and the custodian of record, meaning the company's witness or signatory.